The platform path for Enterprise Frontier Safeguards (EFS), which is in beta, covers the traffic of customers you serve Claude to, and two cases call for something else. If the goal is EFS for your own team's work, get EFS for your internal organization. If your company accepted only the zero data retention (ZDR) terms and not the EFS terms, follow the User profiles guide.